Until now, Yusuf has sent every step of his market research tool to one Claude model. He has started to wonder whether two models could work together, with one acting as a helper to the other, and he would like a worked example before he redesigns anything. The Claude Cookbooks, Anthropic's code and guides in the GitHub repository anthropics/claude-cookbooks, have a recipe on this called Sub-agents. It is the first entry in the Advanced Techniques category of the README, and it teaches how to use Haiku as a sub-agent in combination with Opus. Haiku takes the sub-agent role in that pairing. Although the recipe is listed under Advanced Techniques, its notebook is stored in the `multimodal` folder, at `multimodal/using_sub_agents.ipynb`, so Yusuf opens it from there.